Copying a model string from Claude API code gives the wrong format on two platforms that host Claude Opus 4.5. Code that calls Amazon Bedrock's Converse or InvokeModel API on `bedrock-runtime` needs a `global.anthropic.` prefix and a `-v1:0` suffix. Code for Claude Models on Google Cloud (Google managed) needs an `@` ahead of the date. The resulting IDs, Bedrock first, are:

```
global.anthropic.claude-opus-4-5-20251101-v1:0
claude-opus-4-5@20251101
```

Both point to a deprecated model whose recommended replacement is Claude Opus 5.6.